The Task 4 chart index of the initiating-coverage skill, in the equity-research plugin of Anthropic's financial-services repository, names nine required charts about the company and its market:

- chart_05: company overview/timeline
- chart_06: key milestones timeline
- chart_07: organizational structure
- chart_08: product portfolio overview
- chart_09: customer segmentation
- chart_15: market size evolution (TAM, total addressable market)
- chart_16: competitive positioning matrix
- chart_17: market share breakdown
- chart_18: competitive benchmarking

All nine are part of the 25 required charts for the equity research report.